**A sample payload I was given has `chat_cowork_unified_metrics`, but our responses don't include that key at all. What is it, and did we break something?**

A missing key is expected in some cases: List User Activity (`GET /v1/organizations/analytics/users`, Claude Enterprise, `read:analytics` scope) omits this field where Chat and Cowork unified is not available. Chat and Cowork unified means Cowork's features inside claude.ai chat. When present, `chat_cowork_unified_metrics` holds the activity recorded while the member had that turned on, in two parts: `chat` for chat activity and `sessions` for Cowork activity. The field is optional and nullable, so handle both an absent key and a null.